An operations analyst at a hotel chain wants a read-only chart of how the call center is organized: which groups sit under which, who answers calls in each, and who supervises. He expects to request a separate permission for every lookup.

One is enough. The Zoom plugin for Claude, in Anthropic's knowledge-work-plugins repository, has a reference file, `granular-scopes.md`, that pairs Zoom API endpoints with OAuth scopes (the permission strings an app needs). It assigns the same scope to every read endpoint in the Zoom Contact Center Teams API:

```
contact_center:read:team:admin
```

That scope covers six calls: get a team, list teams, list a team's parent teams, list a team's child teams, list team agents and list team supervisors. His chart only reads data, so he requests this scope and none of the write, update or delete team scopes.